Every time Aisha asked a question in her agency's Claude for Government admin portal, she began with a long preamble: who she was, which organization she ran, and how it was configured. She kept the paragraph in a notes file and pasted it in each time.

With Ask Claude, the panel where administrators put questions to Claude, she can skip most of that. For every administrator, Claude is given three things with every question: the administrator's role, the name of the open organization, and that organization's saved settings. Claude answers from Anthropic's documentation and from the deployment's data.

Limits apply to the settings. For a list or free text typed into a setting, Claude is given how much is saved and not the content, and it isn't given tokens, keys, or values that the portal masks.